Zoho WorkDrive is a connector listed in the Claude marketplace. It is built on the Zoho WorkDrive MCP Server, which lets AI assistants manage files and folders using natural language. The listing carries an "Add to Claude" link and describes the server in one line: "Zoho WorkDrive MCP Server lets AI assistants manage files and folders using natural language."